**Pre-flight checklist for the harness of a Claude API eval**

Work through these items before the first full paid run. A *case* is one test input, a *rep* is one repetition of it, and a *trial* is one (case, rep) pair.

1. **Measure the extremes.** Find the longest prompt and estimate the longest plausible correct answer, then compare both with the configured context window and `max_tokens`. A clipped response is easy to read as the model choosing to stop, so confirm in advance that no case will hit either limit.
2. **Inventory the environment.** Dependencies should be installed, fixtures present and services reachable. If a missing package sinks a case for every variant, that case measures the environment rather than the system under test. Keep track of obstacles placed on purpose so that they are not confused with accidental gaps.
3. **Confirm the reset.** Each trial begins fresh, inheriting no files, rows, git history, environment variables or cached results from an earlier one.
4. **Fix what can drift.** Pin seeds, sort every collection whose order matters, and set the sampling parameters to the values intended for production.
5. **Trace six failure paths through the runner's code.** Find out what gets recorded when a request times out, when an API or rate-limit error outlasts the retries, when output cannot be parsed, when a response is cut off at `max_tokens`, when a tool throws, and when the grader itself fails. Any path that quietly ends in a 0 among the real answers contaminates the headline score. A path that quietly ends in a pass does equal damage.